A week after questions went out, a buyer finally writes back: "1: yes. 2: anodize clear. 3: see attached." Omar, the estimator, is in a fresh session and dreads rebuilding the request from the original email.

In Anthropic's claude-for-manufacturing plugin, the paused inquiry is resumed and does not start again. According to the intake form contract, a new session brings in the private Open work page, reads the line for that RFQ reference in the `## Open inquiries` block, and opens the intake form from the page's copy. It then continues at `paused_at_step`, the step of Chain 1 (RFQ to quote) where the inquiry was waiting.

The saved form keeps `open_questions` word for word, numbered as sent. The buyer's "2" therefore lines up with the second question exactly as it went out, and answers are matched to questions without guessing.